**Questions and answers on "Preparing your security program for AI-accelerated offense"**

*What is this post?*
It is an initial set of defensive security recommendations and practical tips published by Anthropic. Its premise is that AI is changing the speed at which vulnerabilities are found and exploited.

*Where does the advice come from?*
Anthropic based it on what its own security teams and researchers observed and learned from using frontier AI models to secure real codebases and systems.

*How does it relate to Project Glasswing?*
The post followed the Project Glasswing announcement by less than a week. Anthropic called Glasswing an urgent attempt to apply the strong cybersecurity capabilities of its then-newest frontier model, Claude Mythos Preview, to defense. That announcement and its accompanying technical blog post explained that AI models are rapidly lowering the resources, time and skill it takes to find and exploit software vulnerabilities.

*Are the recommendations new?*
Anthropic acknowledged that many of them are already part of the existing security consensus. It prioritized them according to which controls it had seen hold and which it had seen degrade.

*Do they fit existing compliance reporting?*
For an organization that reports against SOC 2 and ISO 27001, Anthropic said the recommendations will map directly onto controls the organization is already tracking.

*Is the guidance final?*
It was presented as an initial set. Anthropic wrote, "We'll update this guidance as we and our Project Glasswing partners continue our cybersecurity work."